**Q: Claude needs to run things like `grep` and `git push` from a shell. Is there a ready-made Claude API tool for that, and what's left for me to build?**

The bash tool covers this. Anthropic provides it for cases where Claude needs to execute shell commands. It is a client-side tool: Anthropic defines its name and schema, Claude emits the commands, and your harness, the application code that handles tool calls, executes them. The piece that you own is therefore the execution step. You don't have to start from nothing, because Anthropic provides a reference implementation. If you would prefer not to manage a sandbox at all, look at the server-side code execution tool, an Anthropic-hosted container with built-in file and bash sub-tools.